The repurposing matrix in the social-content-engine skill of Anthropic's Small Business plugin maps a 1080×1080 square feed post to four placements. It becomes a 1080×1920 Story or Reels cover with a shorter one-line caption and a sticker prompt, a 1200×630 Facebook feed post with the same message and hashtags dropped to 2, a 1200×627 LinkedIn post reframed to the business outcome with no hashtags, and a 600×400 newsletter block serving as a section header with no CTA (call to action) of its own. Carousel slide 1 can also become a 1080×1080 standalone feed post, which must be self-contained and cannot assume slides 2+.